**Decision guide: where each piece of content goes in a skill**

When a subagent is folded into the main agent with Anthropic's single agent loop kit, it becomes a skill and tools. The kit's skill template (`skill/templates/skill-template.md` in `anthropics/single-agent-loop-kit`) gives each kind of content a place. These questions sort the material.

**Does it describe the goal?** It belongs directly under the skill's title, as one or two sentences on what a good result looks like.

**Is it a step the model would take without being told?** Leave it out. The template's wording is "Leave out anything the model would do without being told."

**Is it a step that is not obvious?** Put it under "How to do it". Steps appear in order, each carries its reason, and the tools to use are named.

**Is it a rule?** Write it under "Rules and why", paired with the reason for it.

**Is it a hard limit?** The tools enforce it. The limit is still listed under "Rules and why", for a different purpose: the agent can then explain an outcome to the user.

**Is it long, like a policy, a table or a spec?** Move it into a file in the skill's folder and link it under "Reference", as the template does with `reference/policy.md`. Linked files are read only when needed.

| Content | Location |
|---|---|
| What a good result looks like | Opening sentences under the title |
| Non-obvious steps, reasons, tool names | "How to do it" |
| Rules with reasons | "Rules and why" |
| Hard limits | Enforced in tools, listed in "Rules and why" |
| Policies, tables, specs | Linked files under "Reference" |